A new administrator at a biotech company takes over an existing spend-reporting script. Before touching it, he wants one terminal command that shows who has spent the most on Claude since September 1, 2026.

The script relies on the legacy Get Per-User Cost endpoint, which returns cost per user in USD, ranked by spend. It requires a Claude Enterprise plan and an API key with the `read:analytics` scope. The key travels as a bearer token in the `Authorization` header:

```bash
curl -G https://api.anthropic.com/v1/organizations/analytics/user_cost_report \
    -H 'anthropic-version: 2026-10-21' \
    -H "Authorization: Bearer $ANTHROPIC_API_KEY" \
    -d 'starting_at=2026-09-01T00:00:00Z'
```

The `starting_at` value is an inclusive, timezone-aware RFC 3339 timestamp, no earlier than 2026-01-01T00:00:00Z and, on the first page, within 456 days of the current UTC day. Cost with no user account, such as Code Review usage, is left out. For new integrations, he should use `GET /v1/organizations/analytics/cost`.